**Is "always search before answering" in the prompt the only way to guarantee retrieval with Claude, or is there a request parameter?**

There's a parameter: `tool_choice` in the Messages API. Naming your custom search tool there forces the call, so the retrieval step of a RAG (Retrieval-Augmented Generation) flow runs every time. In this Python SDK example, `client` is an `Anthropic()` instance, `knowledge_base_tool` defines a tool named `search_knowledge_base`, and `messages` holds the user's question:

```python
response = client.messages.create(
    model="claude-opus-5",
    max_tokens=1024,
    tools=[knowledge_base_tool],
    tool_choice={
        "type": "tool",
        "name": "search_knowledge_base",
        "disable_parallel_tool_use": True,
    },
    messages=messages,
)
```

Run the search, then return the hits as `search_result` blocks in the tool result so that `claude-opus-5` can cite them.